**Breakout Rooms Guide (zoom-meeting-sdk-windows)**

The Breakout Rooms Guide, `examples/breakout-rooms.md`, is the breakout room workflow of the zoom-meeting-sdk-windows skill, which is part of the partner-built Zoom plugin in Anthropic's knowledge-work-plugins repository. It describes 5 roles for breakout rooms in the Zoom Windows Meeting SDK: Creator, Admin, Data, Assistant and Attendee. The guide also explains how to create, configure and manage rooms and how to join and leave them.